# The Earnings Update as a Report Type

Anthropic's GitHub repository anthropics/financial-services holds an agent plugin called earnings-reviewer. One of that plugin's skills, earnings-analysis, comes with a reference file named best-practices.md. The file collects example headlines, tips for success, common mistakes and quality control checklists for writing an earnings update, the research report that follows a company's quarterly results.

The guide defines the report partly by what it is not. An earnings update is not an initiation report, the long document written when coverage of a company begins. Producing an initiation-length report for quarterly results is listed as a mistake, and so is rehashing basics: "Don't spend 3 pages explaining what the company does". The update should be concise and stay on the quarter.

Length and labeling follow from that scope. The format checklist fixes the report at 8-12 pages, neither shorter nor longer. Page 1 takes an earnings summary format and carries "EARNINGS UPDATE" in its title rather than "Initiating Coverage". The title is event-driven, along the lines of "Strong Q3 Results...".

Timing is the other constraint. The guide states that speed matters and asks for publication 24-48 hours after earnings. A report that appears 5 or more days after earnings loses relevance, and the guide counts that delay among its common mistakes.

A short, fast report still has to look beyond the press release. The guide asks the writer to reference what management said on the earnings call, and, if similar companies have already reported, to note how the company performed relative to them.